Support for API version 2026-10-21 was flagged as a breaking change when it reached the Anthropic TypeScript SDK, and the release that carried it was 1.0.0, dated 2026-10-21. Developers who list spend limits received two additions in that same release. They could filter the list by workspace with `workspace_id`, and the set of scope types gained a new value named `usage_tier`.